Windsor.ai for YouTube & Video is a plugin in the Claude marketplace, made by Windsor.ai. It brings YouTube channel analytics into Claude through Windsor.ai, and its tools are built for video. Among the things it covers are daily views and watch time, top videos, audience breakdowns and traffic sources. The plugin's listing describes it as read-only.